**Decision guide: which way to run cold-start-interview**

The setup skill of the corporate-legal plugin (in Anthropic's claude-for-legal repository) is intended for five occasions: a fresh install, a CLAUDE.md that still has `[PLACEHOLDER]` markers, the start of a new deal, a re-check of integrations, or a refresh of one module. A module is one of the plugin's practice areas. The argument hint lists the options:

```
[--redo | --new-deal | --check-integrations | --module [m&a | board | public | entities]]
```

**Start from the state of the config file.** The skill has Claude read `~/.claude/plugins/config/claude-for-legal/corporate-legal/CLAUDE.md` and act on what it finds.

| State of the file | What Claude is told to do |
|---|---|
| It does not exist | Start the interview |
| It contains `<!-- SETUP PAUSED AT: -->` | Greet the user and offer to resume from that section |
| It has `[PLACEHOLDER]` markers and no pause comment | Offer to start fresh or resume where the placeholders begin |
| It is populated, with neither marker | Skip setup unless `--redo` or `--module [name]` is given |

**Then choose a flag by goal.**

- To replace the whole profile, use `--redo`. It is a full re-interview, and it overwrites all sections.
- To add one practice area or update it, use `--module` with `m&a`, `board`, `public` or `entities`.
- To begin a transaction, use `--new-deal`. It bypasses house setup, goes directly to per-deal context and applies to the M&A module only.
- To see what is connected, use `--check-integrations`. The interview is skipped, only the Part 0 `What's connected?` check runs again, and the `## Available integrations` table in the config CLAUDE.md is rewritten.